Every request from a furniture maker's quoting tool carries a beta header that the original author added so Claude could load the company's bundled pricing procedures. A new hire reviewing the code asks whether the tool still rests on a preview feature.

It does not. Agent Skills and the Skills API (`/v1/skills`) came out of beta on the Claude API on August 19, 2026. Requests no longer required the `skills-2025-10-02` beta header, and that included Messages API requests that load Skills through the `container` parameter, which is how the quoting tool uses them.

Removal was not urgent, because requests that still sent the header continued to work unchanged. The new hire can leave it out of new code and move the existing calls off it on the team's schedule, following Anthropic's guide for migrating from `skills-2025-10-02`.